**Context growth in an uncompacted agent loop**

An agent that uses tools resends its conversation history, including earlier tool results, each time it calls Claude. Compaction counters this by swapping the history for a model-written summary. The Claude Cookbook tutorial "Automatic context compaction", published November 24, 2025, began by measuring what happens in its absence. A customer service agent on `claude-sonnet-4-6` worked through a queue of 5 support tickets using the beta tool runner in the Anthropic Python SDK, with the `compaction_control` parameter left unset.

Selected turns from that baseline:

| Turn | Input tokens | Output tokens | Messages in history |
|---|---|---|---|
| 1 | 1,537 | 57 | 1 |
| 8 | 3,079 | 56 | 15 |
| 27 | 7,196 | 372 | 53 |
| 37 | 9,475 | 297 | 73 |

Three patterns stand out in the log.

The history lengthened at a fixed rate. Two messages were added per turn, taking the count from 1 at the start to 73 on turn 37.

Input size followed the history upward. Each turn contributed more tokens to the next request, so per-turn input climbed linearly from 1,537 to 9,475 tokens. Growth of this kind means heavy token consumption, and it can bring a long task to its context limit quickly.

Output showed no such climb. The shortest turn produced 56 tokens and the longest 372, so what `claude-sonnet-4-6` wrote was small beside what it read. Nearly all of the run's usage was input.

The run covered only five tickets. A queue of 20 to 30 tickets fills the history in the same way, with every classification, knowledge base search and drafted response staying in context.